The project plan for a concert venue's seat-finder assistant has a first ticket that reads "generate a secret, then decide where to keep it." The developer would like one less secret to store, but takes for granted that calling Claude requires one.

That assumption is worth checking before the ticket is started. The secret in question is a Developer API key, which is created in the Claude Console and lets code call the Claude API. It may not be needed, since Claude Platform also has authentication methods that don't use a key. "Choose your path" on the Authentication page helps with picking one.

The developer reviews those methods first. If a key remains the best fit for the seat finder, he creates it at `platform.claude.com/keys/api-keys` and sets it in the `ANTHROPIC_API_KEY` environment variable.